Dmitri, a data engineer, believes longer notes are safer, so his project's instructions for Claude repeat what the code comments already say and state things any reader could see. The Conciseness criterion in the claude-md-improver skill's CLAUDE.md rubric penalizes that. It awards 15 points for dense, valuable content: no filler or obvious information, every line adding value, and no redundancy with code comments. Mostly concise text with some padding gets 10, text that is verbose in places gets 5, and a file that is mostly filler or restates obvious code gets 0. Dmitri should cut any line that duplicates a comment or adds nothing new. The skill comes from the CLAUDE.md Management plugin in `anthropics/claude-plugins-official`.